Three colleagues at a professional association share the work of an annual meeting. Devon plans the program, Aiko writes the promotional emails, and Sam keeps the records in order. They wonder whether one Claude connector could serve all of them or whether it targets only technical staff.

Blackthorn Forge MCP for Native Salesforce Event Management, an MCP server that gives Claude tools for event work, names its audience plainly. Blackthorn says it is built for planners, marketers and ops teams, which matches the three roles at the association. The description carries a condition: those teams are running events on Blackthorn's Salesforce-native package. Before adding it from the Claude marketplace, the group should check that their events are managed in Blackthorn Events, because the server reads and writes the Blackthorn-managed objects in Salesforce that such a team already uses.